**We sign in through Workforce Identity Federation, and nobody was asked to approve anything when opening the Claude Console. Did we miss a step that'll break our SDK calls later? Product is Claude Models on Google Cloud (Anthropic managed).**

No consent step was missed. People who sign in with Workforce Identity Federation don't get Google's consent screen, the page where Google asks you to allow the Claude Console. The screen has no bearing on your code either, because it applies only to the Claude Console and not to API and SDK calls from your own code. For those calls to send messages, the calling identity needs an IAM role such as `roles/claude.user` or `roles/claude.admin` on the project.